A cloud engineer runs Claude for PowerPoint through Google Cloud Vertex AI. A designer says a deck came out wrong on Tuesday, and the engineer's collector holds thousands of interleaved spans from many people.

His setup is a direct-provider deployment of Claude for M365, a category that also covers Amazon Bedrock, Microsoft Foundry, and LLM gateways. With telemetry going to a custom OpenTelemetry collector, he filters `agent.query` spans, the root span of each user turn, by `session.id` to isolate one session. The `document.url` attribute identifies the file, so he can confirm it is the designer's deck.

Each turn is then rebuilt as in Claude Enterprise deployments: he follows the `agent.query` span's trace ID to its `agent.tool_execution` descendants, orders them by timestamp, and reads `tool.input`, `tool.output`, and `tool.accept_decision`.